The migration ticket at a campground-reservation company has one line: "Replace the old Claude key everywhere with a new one." The old key is a legacy workspace key, tied to no identity, and the developer finds it in three unlike places.

One blanket swap is the wrong plan, because on Claude Platform the replacement depends on where the code runs:

- **The review-tagging pipeline**, a workload with an identity provider, moves to Workload Identity Federation, which needs no long-lived key.
- **The prompt experiments on her own laptop** switch to CLI sign-in.
- **The confirmation-email writer on a plain server** with no identity provider counts as other code, so it gets a personal or service account key. It is shared and unattended, which points to a service account key.

She splits the ticket into three, one for each place the code runs.